Jun, a release engineer at a logistics company, checks his Claude Approvals classifier by hand: he opens old pull requests one at a time, notes the answer he would expect, and tallies matches in a notebook.

A classifier eval in Claude Code covers the same ground. Jun runs `/eval-builder classifier` followed by his custom classifier's name. Claude helps him pick past pull requests, and Jun says which answer the classifier should give for each one, so the expected answers are his own. The eval then runs the classifier on those pull requests and shows how many answers were right.

This works when the classifier's `outputs` key uses `criteria` or `ordinal` types. `/eval-builder` is in public beta and needs a Claude subscription and Claude Code v2.1.346 or later. Classifier evals count toward usage.